Azure, a plugin listed in the Claude plugin marketplace on claude.com, enables Claude to perform real-world tasks, according to its listing. Four such tasks are named there: listing resources, validating deployments, diagnosing infrastructure issues and optimizing costs. The listing gives the scope of this work as "50+ Azure services," so the claimed coverage extends over that many parts of Azure rather than one service.